Mintlify's Claude-based documentation assistant went from prototype to production in two weeks, Anthropic's case study reports. Prompt engineering and designing the context pipeline took most of that time, since the Claude API integration itself was straightforward. Mintlify's documentation maintenance agent took 3-4 weeks to build instead of the typical 7-8 weeks. The case study attributes that build time to the complexity of analyzing codebases and handling git operations rather than to any friction with Claude.